**A single user profile for an entire application under EFS**

*I'm planning our Enterprise Frontier Safeguards onboarding on Claude Models on Google Cloud (Anthropic managed). We'd like one user profile to cover the whole app. My plan is to create a few profiles to try the calls and raise the single-profile idea later. Any problem?*

Reverse the order. To use one user profile for your whole application with Enterprise Frontier Safeguards (EFS) on Claude Models on Google Cloud (Anthropic managed), you need to ask your Anthropic account team before any user profiles are created. That covers the trial profiles you have in mind, so hold off on those calls until you've asked. A company on Claude Platform on AWS has the same requirement: account team first, user profiles afterward.